An OAuth bearer token authenticates a Claude API request only when it is sent in the `Authorization` header with the `Bearer` prefix:

```
Authorization: Bearer <token>
```

Sending that same token through the `x-api-key` header is a known cause of HTTP 401 `authentication_error`. This matters when writing raw HTTP calls, where you choose the header yourself. The 401 is not retryable, so move the token to the correct header before sending again.